**Choosing between lighter load and higher quality for raw Zoom video**

Analysis and recording call for different raw video resolutions, according to the Zoom plugin's capture guide in anthropics/knowledge-work-plugins. An app that analyzes frames suits 360p, because a lower resolution saves CPU and bandwidth. One that records benefits from the better quality of 1080p. In the Zoom Windows Meeting SDK, these choices are the constants `ZoomSDKResolution_360P` and `ZoomSDKResolution_1080P`, and the chosen one is passed to `videoHelper->setRawDataResolution(...)`. A recording app, for example, would call:

```cpp
videoHelper->setRawDataResolution(ZoomSDKResolution_1080P); // Good for recording
```